While waiting for a claude.ai connector (a remote MCP server on your account) to connect, Claude Code's checks can fail in two ways. In one, retries go on automatically, except when the text begins with `Stopped waiting`; repeated failures call for a network check or `claude auth login`, then a fresh run. Its message is `Couldn't check with claude.ai`. In the other, checking ceases although the command stays active: Enter retries, and a second failure means `claude auth login` and a fresh run. `claude mcp add --web` words that one as `Claude Code can't read your claude.ai connectors, so it won't check again`.